Stored time, the moment an integration saved an activity from the Compliance API Activity Feed, can serve as the basis for alerts that detect changes in Security posture. It is the alternative to alerting on the activity's `created_at` field. The two can differ, because an `org_security_control_attestation_updated` activity may become queryable later than the feed's usual 1-minute indexing lag, with a `created_at` that is already in the past when the integration first reads it.